A nonprofit's volunteer webmaster loads Zoom's library for in-client apps from the CDN (the hosted script rather than an installed package). His page breaks with `SyntaxError: redeclaration of non-configurable global property`.

The cause is a variable name. The Zoom Apps SDK CDN script defines `window.zoomSdk` globally, so declaring `let zoomSdk` in app code redeclares it. The zoom-apps-sdk skill in the partner-built Zoom plugin for Claude lists this among its critical gotchas and gives two fixes: a different variable name, or the NPM import.

```javascript
// WRONG - causes SyntaxError in Zoom's embedded browser
let zoomSdk = null;
zoomSdk = window.zoomSdk;

// CORRECT - use different variable name
let sdk = window.zoomSdk;

// ALSO CORRECT - NPM import (no conflict)
import zoomSdk from '@zoom/appssdk';
```

Only the CDN approach has this conflict. The NPM import creates a module-scoped variable, so the name `zoomSdk` is safe there.